A computer science student has just set up Debian on a secondhand laptop and wants Anthropic's app for Claude on it. He is unsure whether to hunt for a download or use the system's package tools.

Claude Desktop for Linux, released in beta on June 30, 2026, installs through apt, the package manager on Ubuntu and Debian. Anthropic describes two steps. First, he adds Anthropic's apt repository, so that apt can find the package. Second, he runs:

```
sudo apt install claude-desktop
```

The package name is `claude-desktop`, and the order matters, because the repository comes before the install command. The result is one app with chat, Claude Cowork, and Claude Code, which are available on all paid plans. The beta supports x64 and arm64 machines.